**Q: Any measured data for the older jumps, Sonnet 4.6 to Sonnet 5 and Fable 5 to Fable 5.1?**

Anthropic measured both on its SWE-bench Pro subset, a coding benchmark in which an agent works alone on one written task and tests check the result. Every model ran at its default effort.

Going from Claude Sonnet 4.6 to Claude Sonnet 5 added 5 points to the score and cost 16% less per solved task. The move from Claude Fable 5 to Claude Fable 5.1 left the score about the same and cost 43% less per solved task.

Scores on this subset aren't comparable to the public SWE-bench Pro leaderboard, and the size of an upgrade's saving depends on the work, so check it on your own tasks.